**Claude Code's own managed settings: four sources**

Claude Code's own managed settings configure Claude Code directly, apart from the Claude Desktop on third-party (3P) configuration. A Code session, the app's embedded Claude Code interface, can get them from any of four sources:

* A `managed-settings.json` file
* An OS configuration profile for Claude Code
* A Windows registry policy under `HKLM\SOFTWARE\Policies\ClaudeCode`
* Server-managed settings, when the Claude API is the inference provider

If a session has any of these, Claude Code treats it as the administrator policy.